Timing only the silence between a finished response and the user's reply understates how old a Claude API cache entry is, because the time spent generating the response counts too. A log of request start times gives the right measurement: each start subtracted from the next. Looking at how those values spread out, and not at their mean, shows how many gaps a given duration would cover. That distribution of start-to-start gaps is the basis for choosing the prompt cache TTL, or time to live.